Which managed policy should go on the principal behind a self-hosted sandbox worker on Claude Platform on AWS? The narrowest sufficient one uses specific IAM actions rather than read wildcards. For environments it has `GetEnvironment` and `ProcessEnvironmentWork`, and for sessions it has `GetSession` and `UpdateSession`. `GetSkill` covers reading skills, while `CallWithBearerToken` permits API key authentication. AWS offers this set of six as `AnthropicSelfHostedEnvironmentAccess`, to be attached to whatever principal the environment worker authenticates as.